**If I connect Chatbase to Claude, could it delete my agents or pull out all my conversations without me meaning it to?**

Not with the default settings, because the Chatbase MCP server ships with delete and export turned off by default. You choose permissions per resource when you connect, so you decide what Claude can reach in your Chatbase workspace. Read-only access is supported if you want Claude to review data without changing anything. Tools such as `chatbase_delete_agent`, `chatbase_delete_source` and `chatbase_export_conversations` are on the server's tool list, but the delete and export actions start switched off.